**Q: New to this. Some sessions in the Compliance API's remote session list belong to an agent rather than a person. Can I still tell who kicked one off?**

Often you can, through `started_by_user`. Each entry from List remote sessions (`GET /v1/compliance/apps/sessions/remote`) has this field, an object with an `id` and an `email_address`. It names the person who initiated a session owned by an automated agent, for example by mentioning Claude in Slack or through a scheduled trigger.

The field is null in two situations. For a user-owned session it is null because the person in the `user` field is the one who started it. For an agent-owned session that had no human initiator, it is null because nobody is there to name.